A conveyor motor failed on second shift and a maintenance technician worked through the cause with Claude. He wants to know how that breakdown shows up in tomorrow's production meeting.

Anthropic's Claude for Manufacturing plugin links the two through Chain 4, "Breakdown to next report," a sequence of skills in which `daily-production-report` is step 2, following `breakdown-diagnosis`. The diagnosis hands over a downtime record, whose shape is defined in `../../shared/contracts/downtime-record.md`.

Step 7 of the report skill folds that record into the downtime log and the exceptions with no transformation. The diagnosis stays labelled as advisory unless its contract says a technician confirmed it. Diagnosis records held out of the rankings are listed under the heading "Blocked — safety status unknown," near the top of the report.